Nobody but Aisha has tried the Claude Code shortcut she wrote for her nonprofit's volunteer developers, and she wants structured opinions from a few of them before announcing it.

The plugin-dev plugin's command-development skill (anthropics/claude-plugins-official) has a testing guide that recommends user acceptance testing: recruiting beta testers for a slash command. It supplies a template for them with three scenarios, each rated 1-5. Basic usage, `/my-new-command`, is rated for clarity. Use with arguments, `/my-new-command arg1 arg2`, is rated for usefulness. The error case, `/my-new-command invalid-input`, expects a helpful error message, and testers rate that message.

Four feedback questions follow:

```markdown
1. Was the command easy to understand?
2. Did the output meet your expectations?
3. What would you change?
4. Would you use this command regularly?
```

Aisha substitutes her command's name and fills in the `[describe]` placeholders for the expected results of the first two scenarios.